A small agency's operations lead keeps explaining the same things to every new analyst: which targets apply, which currency a report uses, and what a given performance measure means. She wants help putting that shared knowledge in order and looks for something she can add to Claude.

The Claude marketplace lists a plugin for this kind of work, Business Context Skills - Automations.app. According to its listing, it provides 12 business context skills. They cover shared business knowledge, KPI (key performance indicator) definitions, account mapping, audience context, currencies, targets, reporting rules, privacy and AI-agent analysis. Her three recurring questions fall under targets, currencies and KPI definitions.

The listing page has an "Add to Claude" link, which opens in a new tab. The included skills it names all begin with the same prefix, as in `business-context-intake` and `business-context-currency-timezone`.